For anyone weighing the cost of having Claude build a web or mobile app on a visual builder, the limit that may apply is the usage limit of their own Claude plan. The builder's AI credits are not consumed by work done through Claude, and getting started is described as free. These terms come from Bubble's Claude marketplace listing and refer to Bubble AI credits.